`3-statement-model` is one of the skills in the Model Builder plugin for Claude. It completes, populates and fills out templates for 3-statement financial models, which are models made up of an Income Statement, a Balance Sheet and a Cash Flow Statement. According to the plugin's marketplace listing, the skill is meant to be used when someone asks to have model templates filled out.